Weather data for a crop-planning product lives behind an MCP server in the company's Kubernetes cluster, unreachable from outside. The platform engineer has created a connection for it in the Claude Console, no traffic is flowing, and he has started writing manifests by hand for the in-network side.

The connection is an MCP tunnel, in research preview on Claude Platform. No traffic flows until the tunnel stack is running inside the network and dialed in with the tunnel token. On Kubernetes, the stack can be installed with the Anthropic Helm chart, following the "Deploy MCP tunnels with Helm" guide.

That guide covers both the recommended programmatic-access flow, which uses Workload Identity Federation, and the manual flow, where he supplies the token and server certificate as secrets. Either way, the tunnel needs an active CA certificate to accept connections. For a single host, a Docker Compose guide exists instead.